**Before I add the claude-tag-troubleshoot plugin to our setup, I'd like an inventory. What skills and commands does it actually ship with?**

It ships with two skills and one command. The skills are `config-guide`, a reference for configuring @Claude (the agent that responds when tagged in a connected chat surface), and `debug-plugins`, a diagnostic that works out which configured plugins and skills loaded and which failed. The single command runs the `debug-plugins` skill against the current session:

```
/claude-tag-troubleshoot:debug-plugins
```

The claude-tag-troubleshoot README lists no separate command for `config-guide`.